**What happens to a PDF inside the Claude API**

A PDF sent in a `document` content block reaches Claude in two forms. The system first renders every page as an image. It also pulls the text out of each page and supplies that text next to the matching page image. What Claude analyzes is therefore a mixture of text and pictures. All active Claude models support PDF processing.

The page images explain why PDF support covers more than words. A developer can ask about a bar chart in a financial report, a diagram, or other content that is not text, because the picture of the page is part of the input. Claude's reply can rely on the written content, the visual content, or both, where the PDF is relevant to the question.

The same two-part handling determines token use. A PDF's count depends on how much text is extracted in total and on how many pages it has, so every page carries two costs:

- **Text:** typically 1,500–3,000 tokens per page, varying with how dense the content is.
- **Image:** no more than 1,568 visual tokens per page. This ceiling is the same on every model, since the API sizes page images to fit the limits of the Standard resolution tier.

PDF support relies on Claude's vision capabilities and shares the limitations of other vision tasks, so the state of the pages matters. Documents give the best results when they use standard fonts, their text is clear and legible, and their pages are rotated upright. Large PDFs should be divided into chunks when needed.